**Notifications that arrive before an MCP result**

A Model Context Protocol (MCP) client waiting on a JSON-RPC request can receive messages like `notifications/progress` or `notifications/message` before the final answer. These notifications belong to that in-flight request, and the 2026-07-28 specification says a server MAY send them, so they are not guaranteed. The exchange ends when the server returns either a result or an error. This sequence is the Request and Response pattern.